A homebrewing app's assistant, built on Claude Managed Agents, forgets each brewer's kettle size between chats. Its developer, Ingrid, concludes that finished conversations simply evaporate and that nothing is left on the platform afterward.

Two different things are involved. Each session starts with a fresh context by default, which explains the forgetting. Memory stores, a beta feature of Managed Agents, fix that by carrying information such as user preferences across sessions. The session itself, however, is a stateful resource, and its transcript persists until the developer deletes it. Ending a conversation does not remove the record.

Ingrid should also know that memory stores are not eligible for zero data retention (ZDR). The one exception is self-hosted Managed Agents under Legacy ZDR. If she wants last month's brewing conversations gone, she has to delete them herself.